A copywriter at a startup has three pet corrections: lowercase the words in headlines after the first, stop mixing up "sign up" and "signup", and never describe the product as a platform. They live on a sticky note, and he retypes them whenever he asks @Claude in Slack for a draft.

Claude Tag can hold these rules in channel memory, the entries saved for a Slack channel. The phrase that saves them is "remember for this channel", and all three fit in one message:

```text
@Claude remember for this channel: headlines use sentence case, "sign up" is the verb and "signup" is the noun, and the product is never called a platform.
```

From then on, Claude applies these tone and terminology rules to every draft in that channel. The entry is a single sentence, which suits channel memory, where long entries crowd out everything else.